While sketching a system diagram for a planned agent, an enterprise architect at a logistics firm had two boxes to place. One was where the agent would run its tools, and the other was the internal services it would call. She wanted to know whether both could sit inside her company's existing boundary line.

According to Anthropic, they can with two Claude Managed Agents capabilities announced at Code w/ Claude London 2026. Self-hosted sandboxes (public beta) move tool execution to an environment the customer controls. MCP tunnels (research preview) connect the agent to private Model Context Protocol (MCP) servers. Anthropic said that with both, the environment where an agent executes tools and the services it reaches run within the enterprise's established boundaries. The agent loop itself, which handles orchestration, context management and error recovery, stays on Anthropic's infrastructure, so it belongs outside the line on her diagram.